Dynamic workflows in Claude Managed Agents let an agent run many agents in phases as a background workflow run, and setting them up has two parts. One part is a line in the agent's system prompt that tells it when to start a workflow run. The other is the `workflows` setting that enables the feature in the agent's `multiagent` configuration:

```
multiagent: {type: "multiagent_20261001", workflows: {type: "enabled"}}
```